A front-end developer has drafted his startup's colors, type and components as a design system in Claude. He tells the art director to try it, and she replies that it's nowhere in her menus. He nearly sends screenshots instead.

Nothing is broken. At first, only the creator can use a new Claude design system. To bring in reviewers, he selects **Share** at the top of the design system's page and invites them. It then appears in their + > Design system menu under **Shared with you**. Anyone who should be able to change it needs edit access, so he gives that to the art director.

Sharing with specific people is open to anyone with access to the feature, while sharing with the whole organization takes an owner of the organization. Design systems are in beta on Pro, Max, Ultra, Team and Enterprise plans.